**Q: I pushed a freshly generated organization UUID to our Claude Desktop on 3P fleet while tidying the config, and now people say their sessions and skills are missing. Isn't that ID just a telemetry label?**

It is more than a label. In Claude Desktop on 3P (third-party deployments), `deploymentOrganizationUuid` ("Organization UUID") tags telemetry, and it is also the value that users' local data is stored under. Changing it leaves data behind: sessions, skills and plugins stored under the previous UUID do not move to the new one.

That matches what your users report, since their data was stored under the old value. Treat the UUID as a stable identifier, and change it only if you accept that the existing sessions, skills and plugins will not follow.